**A dash, or no limit, for Code Review spending**

An organization that had Code Review on before adding its Claude Approvals policy has no Code Review spend limit until an Owner enters one. The other case is a dash displayed in the limit's place: there, the first billed review that a policy starts causes a monthly limit to be set for the organization, adjustable after the amount appears. Both cases concern the **Claude Code Review** row, found under **Services** at **Organization settings > Usage**.